Luis manages sales for a wine distributor and keeps emailing screenshots of his charts to regional reps. The figures are stale within days, and the reps aren't hooked up to the systems the numbers come from.

Live sharing in Claude Data, Anthropic's product formerly named Claude Dashboards, addresses this. It was in beta as of November 10, 2026. Colleagues can see up-to-date numbers when they open a shared dashboard, even if they don't have access to the connectors that keep that data current. A connector here is the link to a data source such as a warehouse or CRM.

The feature has a defined limit. Viewers see the results of the queries that the sharer has approved, and they can't run others with the sharer's access. Luis's reps would get current results for the queries he approved, and nothing beyond those through his access.